**Q: Our MCP client shows the user the same prompt on every poll while a task waits for input. What are we doing wrong?**

Your client is probably treating each poll's contents as new. In SEP-2663, the MCP Tasks Extension proposal created 2026-04-27, a `tasks/get` response with status `input_required` lists all outstanding requests in `inputRequests`, so one request can appear in several consecutive polls.

The proposal gives clients two recommendations. They SHOULD deduplicate `inputRequests` keys across consecutive polls, so that the same request is not presented to the user or model more than once. They SHOULD also track those keys to avoid responding to a request more than once. The key is a reliable identifier because a server has to keep each key unique over the task's lifetime. SEP-2663 is a historical record, and the current MCP specification takes precedence.